The incident runbook for a coworking-space assistant says to pause the feature for all locations whenever Anthropic takes action against any operator. A developer reviewing it wonders whether that is necessary.

It isn't. The product creates a Claude Platform user profile for each operator, its end customer, and sends that profile's ID on the operator's inference requests. When Anthropic acts against a profile, it opens an enforcement action, which is either a restriction or a ban, and the action belongs to that profile alone. While it is open, Anthropic can refuse some or all inference requests carrying that ID. Requests made for the other operators aren't affected.

The runbook can narrow to one account: retrieve it with `GET /v1/user_profiles/{id}`, read `enforcement_status` and `enforcement_actions`, and prepare for refusals on that operator's traffic only.